**Whose reasoning can Claude Opus 5.5 pick up when a conversation is routed to it? We'd be coming from Claude Fable 5.1 in some cases.**

Claude Opus 5.5 reads `thinking` blocks from Claude Opus 5, from earlier Opus, Sonnet and Haiku models, and from Claude Sonnet 5.5 and Claude Haiku 5.5. These rules work the same way on every platform that offers both models. It does not read blocks from Claude Fable or Claude Mythos models. Your Claude Fable 5.1 route therefore counts as a downgrade: the request returns 200, but the Claude Fable 5.1 blocks are left out of that call, and with the beta header on each one is reported with the reason `model_binding_mismatch`.